**Q: Is there required text for the result I send back to the `wait` tool?**

The Claude Messages API doesn't check it, but Anthropic recommends wording for async tools that tells Claude how the wait ended. Pick the `content` by what the message holding the answer contains. A late result is a further result for an earlier running call.

- With a late result, running or final: `A result arrived.`
- Without one, while a call stays running: `No news. The wait ended after {seconds} seconds.`
- Without one, and with no call left running: `No call is running.`

Replace `{seconds}` with the whole seconds for which you held the `wait` call unanswered. Use `0` if you answered without holding.